**Q: I turned on fast mode for my Managed Agents agent in Terraform. Deleting the `speed` line puts it back to standard, doesn't it?**

It doesn't. On the Anthropic Terraform provider's `anthropic_beta_agent` resource, removing `model.speed` from the configuration keeps the current value until the model `id` changes. To go back, set the value explicitly:

```terraform
model = {
  id    = "claude-opus-5-5"
  speed = "standard"
}
```

The field accepts two values. `"standard"` is the default, and `"fast"` provides significantly faster output token generation at premium pricing. Not all models support `fast`, and invalid combinations of model and speed are rejected at create time.